Efficiency AI is what most companies that Cox Communications talks to are going after, and everyone needs it, according to Cox Head of AI Eric Pace. Cox's own framework was wider because president Mark Greatrex pressed for top-line growth and experience as well. Within the three focus areas of revenue growth, experience and expense, Greatrex left the AI team free to find its own methods. Pace credited the company's governance with allowing the team to reject many ideas and keep only the ones it expected to bring real benefit.